**A plugin script stops on a fresh Windows machine**

An onboarding script at a consultancy changes plugins with a `claude plugin` command, redirecting its input while output prints to the terminal. On new Windows machines it stops with an error.

Such a command can't read the keyboard, so nobody can answer the approval dialog for Claude Code server-managed settings (Teams and Enterprise). That happens with piped or redirected input on Windows, or on macOS and Linux when `/dev/tty` also can't be opened.

When Claude Code doesn't wait for the settings fetch at startup, the command leaves the delivered settings unapplied. Without cached settings, a command changing plugins or marketplaces stops with an error; with them, it uses the last-approved settings. The dialog appears the next time `claude` runs in a terminal, so users should do that first. Piping or redirecting output too makes it a non-interactive run instead.